**Three goals of a malicious page**

Reaching internal services, extracting files from the host, and causing real-world actions are what a hostile page or injected text may attempt. The opening exists because a model like `claude-sonnet-5-6` chooses its next step from page content. A throwaway browser is the only case for running a driver without full precautions. Otherwise, Anthropic's beta browser toolset for Python and TypeScript calls for all six safety steps (URL policy, request interception, egress policy, confined file transfers, `confirm`, per-session isolation) along with the precautions listed under Security considerations.